Skills and plugins count as chat content on Claude Enterprise, so a customer-managed encryption key (CMEK) encrypts them. Connector-provided skills carry an exception. After an owner turns on skills from connectors, Anthropic caches each connector's list of skills and encrypts that cache with Anthropic's key. The list records every skill's frontmatter, such as name and description, plus the paths, sizes, and hashes of its files.